**Recognizing a plugin eval that stopped early**

A Claude Code plugin eval can end before the suite completes, and `claude plugin eval` (v2.1.269 or later) reports how. Termination, such as a CI timeout, gives 143. An interruption gives 130 and leaves partial results. Reaching the cost ceiling set by `--max-cost-usd`, or having the credential rejected before or at the first run, gives 2; in that case the JSON result document still exists and carries `partial: true` along with the reason.